A weather-alert service runs a prototype agent whose scripts call a forecasting API without ever seeing the real key. The prototype uses a cloud environment in Claude Managed Agents (beta) with an environment variable credential stored in a vault. Code in the sandbox sees a placeholder, and Managed Agents swaps in the real secret only in outgoing HTTPS requests to the hosts the credential allows.

The operations lead now proposes running the agent's tools on the company's own machines. That plan means a self-hosted sandbox, and environment variable credentials are not available with self-hosted sandboxes. The placeholder arrangement would not carry over. If the design depends on that credential type, the agent stays in a cloud environment, which is also the recommended choice unless tools must run on infrastructure you control.